**`{"type": "disabled"}` for `workflows` and `subagents`**

Setting `workflows` to `{"type": "disabled"}` turns off dynamic workflows, the background programs that run many agents, for a Claude Managed Agents agent (beta). The same value on `subagents` turns off delegation to subagents. Either setting stays off until an update turns it on again. Sending `null` has the opposite effect: it applies the default, which is enabled for both. These settings belong to the `multiagent_20261001` type, which Amazon Bedrock doesn't accept.

```json
{
  "multiagent": {
    "type": "multiagent_20261001",
    "workflows": { "type": "disabled" }
  }
}
```